"Where's the delete method?" A toy maker's developer needs to take a team label off a claude.ai project that several teams now share.

Removing a project tag uses the ordinary update call, with the tag key (the label's category) set to `null`, written `None` in the Python SDK:

```python
client = anthropic.Anthropic()

project_tags = client.beta.organization.apps.projects.tags.update(
    "claude_proj_01KGp4eZNug9ri4kE35RSppq",
    tags={"team": None},
)
```

The response holds whichever tags remain on the project.

Two consequences deserve a check first. Usage that occurs while the project has no `team` value stays untagged in reports, even if the tag is set again later. And when the tag key or the value is archived, the tag can't be set again after removal. The Admin API for project tags is in beta for eligible Claude Enterprise organizations.